# Properties of the key versus settings around the key

Troubleshooting a customer-managed encryption key (CMEK) for Claude is easier with two questions kept apart: is this a suitable key, and do its surroundings let Anthropic use it? Azure Key Vault and Claude Platform on AWS illustrate the split.

**The key itself**

On Azure Key Vault, the key must be of a supported type, and an AES key must be at least 256 bits long. The fix for an unsupported type or a shorter AES key is to create a key of a supported type and add that key in its place. The organization tag is also required, and it belongs on the key's current version.

On Claude Platform on AWS, state and location decide suitability. The key has to be enabled, it has to be single-Region, and it must share both its AWS account and its region with the workspace.

**The surroundings**

A correct Azure key can still fail verification for two reasons. A role assignment made moments ago may need a few minutes to take effect, so wait and try again. The vault's network rules may also block Anthropic; check them against the vault settings Anthropic needs.

A correct AWS key can still fail to attach because of its policy. Compare the output of `aws kms get-key-policy` with the policy on the setup page. Should attaching keep failing, the denied `kms:` event in CloudTrail, in the key's account, names the calling principal and, if the call was cryptographic, the encryption context.